**Link text is visible in the status line but not clickable**

When a Claude Code status line shows the text of an OSC 8 link yet clicking does nothing, Claude Code may not have detected that your terminal supports hyperlinks. Detection can be overridden with an environment variable that must be in place before launch. PowerShell users assign it in the current session and then start Claude Code:

```powershell
$env:FORCE_HYPERLINK = "1"; claude
```

The bash form puts the same variable, `FORCE_HYPERLINK`, in front of the command:

```bash
FORCE_HYPERLINK=1 claude
```